Four auth models are listed for a Zoom Rivet server, picked module by module: Client Credentials, User OAuth, S2S OAuth and Video SDK JWT. Selecting the modules and their auth models comes first. Next, one or more clients are instantiated, supplied with credentials, a webhook secret and a port for each module. This ordering forms the first two steps of the common lifecycle pattern in the Zoom plugin's `rivet-sdk` skill for Claude.